Each headline claim in the finished forecast report gets checked and corrected after the report is written, which happens in phase 5, Report. One phase earlier, in phase 4, Model, a Monte Carlo simulation is built and handed to a critic for review. Those two phases close the five-phase workflow of Clinical Trial Forecast, Anthropic's Claude Science skill for estimating a registered clinical trial's probability of success.